The `contact-center/ios` skill of the partner-built Zoom plugin for Claude comes with five supporting files for work on the Zoom Contact Center SDK for iOS. Four appear as quick links, and the fifth, `RUNBOOK.md`, is listed under operations as a 5-minute preflight and debugging checklist. The full set is:

```
concepts/sdk-lifecycle.md
examples/service-patterns.md
references/ios-reference-map.md
troubleshooting/common-issues.md
RUNBOOK.md
```